The Batch API discount is a Messages API pricing modifier that does not extend to Claude Managed Agents sessions. Sessions are stateful and interactive, and Managed Agents has no batch mode to which the discount could attach. Other pricing rules do carry over to sessions, including prompt caching multipliers, fast mode premium pricing and the data residency multiplier, but batch pricing isn't among them.